At a retailer with many development teams, Rafael notices that pull request reviews from Claude Code differ from desk to desk. Several developers keep their own version of the review routine under the same name as the company's, and some projects have theirs too. His director wants one version to win everywhere.

Rafael should deploy the routine as an enterprise skill through Claude Code managed settings. Enterprise skills take the highest priority: they override personal and project skills with the same name. An administrator places the skill in `.claude/skills/` inside the managed settings directory on each machine, such as `/etc/claude-code/.claude/skills/` on Linux. Enterprise deployment is the right choice for mandatory standards, security requirements, compliance workflows and coding practices that must be consistent across the organization. The deciding word is "must," and Rafael's review standard qualifies.